`blended-revenue-analyst` is included in Windsor.ai for CRM & Pipeline, a plugin in the Claude marketplace. It joins ad spend with GA4 (Google Analytics 4) and CRM data through Windsor.ai to show which channels and campaigns produce leads, deals and won revenue. Its measures include cost per lead, cost per opportunity and cost per won deal.